**Getting a binary file into Linear**

Uploading a binary attachment to Linear happens in three steps. First, the caller requests a pre-signed upload URL by giving the file's content type, filename and size. Second, it PUTs the bytes to the returned `uploadUrl`. Third, it refers to the file using `assetUrl`, which arrives in the same response along with `headers`. The GraphQL call behind the first step is `fileUpload`, as described in the linear-api skill of Anthropic's claude-tag-plugins repository.

```graphql
fileUpload(contentType, filename, size)
# returns
{ uploadFile { uploadUrl assetUrl headers } }
```